**Q: Our history serializer strips block types it doesn't recognize and sometimes reorders content. The `fallback` block looks purely informational. Does it matter if it gets dropped?**

It can get your request rejected. In the Claude API's server-side fallback beta, the `fallback` block shows where a refusing model handed over to another one, and the API relies on its position to validate the thinking around it. If a request includes thinking from both sides of the handover and the block is absent or has been moved, the API rejects it.

Teach the serializer to preserve each `fallback` block in its original place. After a refusal partway through a stream, also leave out `thinking` and `redacted_thinking` blocks that precede the last `fallback` block, and keep those that follow it.